An aquarium's developer opens an editor to script two changes to Claude's Slack setup. The volunteers' channel wants Claude to avoid husbandry jargon, and the infrastructure lead wants tool access tracked alongside everything else that the team defines in Terraform.

His first idea was to call the Bundle endpoints of the Claude Tag API, a beta for Claude Enterprise organizations only. A Bundle is a named set of access, such as connectors and repositories, with optional instructions for Claude. Neither request needs those calls.

For the volunteers, the instruction applies to a single place and has nothing to do with a set of tools. Giving instructions to one channel or workspace is done by changing Claude Tag settings. For the infrastructure lead, the team already uses Terraform, and teams in that position can manage Claude Tag with Terraform.